**Q: Is Claude Haiku 5.5 one flat price per token, like I assumed when I built my cost spreadsheet?**

No. The rate for Claude Haiku 5.5 depends on how large the prompt is, so your spreadsheet needs two tiers. Prices are per MTok, meaning per million tokens:

| Prompt size | Input | Output |
|---|---|---|
| 100K tokens or fewer | $0.10 | $0.50 |
| More than 100K tokens | $0.50 | $2.50 |

A prompt of exactly 100K tokens still falls in the lower tier. Above that line, both the input rate and the output rate are five times higher. Since Haiku 5.5 has a 1M context window, long-document requests can easily land in the upper tier, while short classification prompts stay at $0.10 / $0.50.